**Advisor tool: Sonnet and Haiku models on Google Cloud (Anthropic managed)**

The advisor tool lets a lower-cost executor model consult a more intelligent advisor model while it generates. On Claude Models on Google Cloud (Anthropic managed), the tool's Messages API beta lists these Sonnet and Haiku models as supported: Claude Sonnet 5.6, Claude Sonnet 5.5, Claude Sonnet 5, Claude Sonnet 4.6, Claude Haiku 5.5 and Claude Haiku 4.5.